**Our front end builds the authorize link in JavaScript for every other OAuth provider, with all the parameters in the URL. Can we do the same for Claude Platform OAuth?**

No. Claude Platform OAuth (beta) begins on your back end. Your server first `POST`s all the authorization parameters, along with its client authentication, to the pushed authorization request (PAR) endpoint, `https://auth.claude.com/v1/oauth/par`. That endpoint replies with HTTP 201 and two values, `request_uri` and `expires_in`.

Only then does the browser get involved. Send the person to the approval page with exactly two parameters, your OAuth app's `client_id` and the `request_uri` that the PAR endpoint returned:

```
https://auth.claude.com/oauth/authorize?client_id=YOUR_CLIENT_ID&request_uri=VALUE_FROM_PAR
```

The front end's part is therefore to follow a short link that depends on the back end's earlier PAR call.